**When 2 CPUs and 2 GiB fall short**

A cluster with exactly 2 CPUs and 2 GiB of memory to spare covers the pods that normally run, at 1 CPU and 1 GiB requested apiece. It leaves nothing for the third pod that appears during a rollout. Space for all three is what Kubernetes must offer before an engineer installs the MCP tunnel stack for Claude Enterprise.